A compiled grammar is what the Claude API builds from each structured outputs schema on Claude Mythos Preview and on models with a version number of 5.5 or lower. Building it takes time, so the first request that uses a particular schema has additional latency. The API then caches the grammar, and later requests with that schema are much faster. Each distinct schema has its own first use and its own compilation delay.